`capability_access_all` grants every product feature when it is the `action` of an `organization` permission on a Claude Enterprise custom role. Its narrower sibling, `capability_access_all_ga`, grants every stable product feature, meaning each one not labeled beta or research preview. Both are blanket grants in the Admin API's role permission list, and both have the same three exclusions: model access, the admin-panel permissions prefixed with `permission_`, and `inference_hooks_inspection`. A role holds `inference_hooks_inspection` only through a permission row that names it.